Five file operations are available to Go programs that use the Claude Files API. Adding a file is done with `Upload`, listing files with `List`, removing a file with `Delete`, downloading with `Download`, and reading a file's metadata with `GetMetadata`. All five live under `client.Files`, which works without a beta header from Go SDK version 1.65.0 onward. Code that reaches for `New` or `Create` to add a file has the name wrong; the call is `client.Files.Upload`.